**Busy, unanswered or ended calls in the Zoom Windows Meeting SDK**

If the telephone service is busy, the Zoom Windows Meeting SDK's phone error code is 1, `PhoneFailedReason_Busy`. If the service is not available, the code is 2, `PhoneFailedReason_Not_Available`. A user hanging up corresponds to 3, `PhoneFailedReason_User_Hangup`, and no answer corresponds to 5, `PhoneFailedReason_No_Answer`. Some other failure is reported as 4, `PhoneFailedReason_Other_Fail`. The initial status has the value 0 and is called `PhoneFailedReason_None`. The Zoom plugin in anthropics/knowledge-work-plugins records these codes in its Windows troubleshooting guide for v6.7.2.26830.